**Before I design this: what are my options for servicing custom tools in a Claude Managed Agents session from TypeScript, and how much does each leave to me?**

You have two. In the first, you write the whole streaming loop: read `agent.custom_tool_use` events, check `evaluated_permission`, run the tool, send `user.custom_tool_result`, answer approvals and reconnect dropped streams.

In the second, you start the SDK's session tool runner with `client.beta.sessions.events.toolRunner` and run it next to an event loop of your own. The runner executes allowed custom tool calls, sends their results and reconnects. Two jobs stay with you: it sends no `user.tool_confirmation` events, and it does not show the agent's messages. Either way you keep a loop, and that loop must reconnect until the turn is over. With the runner, use the latest `@anthropic-ai/sdk`, since an older runner can run a denied call.